**Q: I listed a role's permissions on our Claude Enterprise org and got back exactly 20 rows. I assumed that's a hard cap per request. Is it?**

No, 20 is only the default page size. The Claude API's List RBAC Role Permissions endpoint, `GET /v1/organizations/rbac_roles/{rbac_role_id}/permissions`, accepts an optional `limit` query parameter that sets the number of items per page. It can be any number from 1 to 1000, and it is 20 when you leave it out.

```bash
curl "https://api.anthropic.com/v1/organizations/rbac_roles/$RBAC_ROLE_ID/permissions?limit=1000" \
    -H 'anthropic-version: 2026-10-21' \
    -H "Authorization: Bearer $ANTHROPIC_API_KEY"
```

Whatever `limit` you choose, look at `has_more` in the response to learn whether results remain beyond the page. The RBAC Roles API is available to Claude Enterprise organizations only.